Seven recurring mistakes make up the list Claude checks an analysis against before it goes to stakeholders. The first is join explosion, in which a many-to-many join silently multiplies rows and inflates counts and sums. The remaining six are survivorship bias, incomplete period comparison, denominator shifting, average of averages, timezone mismatches and selection bias. Working through this pitfall catalog systematically is an instruction of validate-data, a skill in Anthropic's Data Analyst plugin.